**Keeping files and Python state across code execution requests**

A file written during one Claude API request can be read in a later one if both use the same code execution container. Interpreter state carries over only with tool version `code_execution_20260120` or later plus programmatic tool calling, which Claude Haiku 4.5 lacks. The mechanism is to send the earlier response's container ID in the `container` parameter, shown here with the Python SDK:

```python
client = anthropic.Anthropic()
tools = [{"type": "code_execution_20250825", "name": "code_execution"}]

first = client.messages.create(
    model="claude-opus-5-6",
    max_tokens=4096,
    messages=[{"role": "user", "content": "Save a random number to '/tmp/number.txt'"}],
    tools=tools,
)
second = client.messages.create(
    container=first.container.id,
    model="claude-opus-5-6",
    max_tokens=4096,
    messages=[{"role": "user", "content": "Square the number in '/tmp/number.txt'"}],
    tools=tools,
)
```